Before writing any drawing code, Mateo, who maintains a Linux recording service for an online tutoring company, is filling in the start-up settings. He knows his program will receive both camera video and shared screens as uncompressed frames, and he wants to know how that memory should be handled.

The Zoom plugin's Linux Video SDK guide, in Anthropic's knowledge-work-plugins repository, marks this as critical: YUV frames can be large, so an app should use heap mode and manage memory carefully. Its summary says to always use Heap as the memory mode. The setting is made at initialization, once for raw video and once for raw share data, which arrives in the same YUV420 format:

```cpp
// Initialize with heap mode
init_params.videoRawDataMemoryMode = ZoomVideoSDKRawDataMemoryModeHeap;
init_params.shareRawDataMemoryMode = ZoomVideoSDKRawDataMemoryModeHeap;
```

Mateo sets both fields, since his service handles both kinds of frame.